**Looking up spend limit increase requests from Rust**

An organization's spend limit increase requests have their own URL path, `/v1/organizations/spend_limit_increase_requests`, yet anthropic-sdk-rust (Anthropic's Rust SDK) nests them under spend limits at `client.beta().organization().spend_limits().increase_requests()`, a beta resource. A `GET` on that path is the method `list(IncreaseRequestListParams)`, which yields `Page<BetaSpendLimitIncreaseRequest>`. A `GET` with `/{spend_limit_increase_request_id}` appended is the method `retrieve(IncreaseRequestRetrieveParams)`, which yields one `BetaSpendLimitIncreaseRequest`.

```rust
// retrieve_params is an IncreaseRequestRetrieveParams
let request = client.beta().organization().spend_limits().increase_requests().retrieve(retrieve_params).await;
```